`"stop_sequence"` and `"max_tokens"` remain valid `stop_reason` values after Text Completions code in the `anthropic` Python SDK is ported to `client.messages.create()`. A normal completion reports a new value, `"end_turn"`. The generated text also moves: instead of `completion.completion`, it sits in those blocks of `message.content` that have `type` equal to `"text"`, which can be joined into one string. Version 1.x removes Text Completions, so response-handling code needs both updates.

```python
text = "".join(b.text for b in message.content if b.type == "text")
```